Orders pour into a food-delivery dispatch tool all evening, and every few seconds it sends `claude-opus-5-6` the same long routing rulebook as a system prompt. The developer already has Claude reusing that rulebook between calls and wonders whether paying for a longer storage period would be safer.

It would add cost without a benefit here. Prompt caching on the Claude Messages API stores a prompt prefix for 5 minutes by default, with a 1-hour duration offered at additional cost. A prompt sent at a regular cadence, more often than every 5 minutes, belongs on the 5-minute cache, because that cache keeps refreshing at no additional charge. The rulebook block keeps its plain marker, with no `ttl` field:

```json
"cache_control": {"type": "ephemeral"}
```

The 1-hour option is meant for prompts reused less often than every 5 minutes.